**How do I avoid a gap in access when CI publishes a plugin?**

*We're moving uploads for a heavily used Claude Enterprise plugin into CI. Content scanning is on and the plugin is unpinned. Anything to do before the first run?*

Decide whether to pin first. An upload through the Plugins API never waits for its scan, which runs in the background. On an unpinned organization-owned plugin the upload is normally served at once, and members then lose the plugin until its `content_scan` reads `completed` with `pass` or `warn`.

Pinning prevents that. Choose the current version with `POST /v1/organizations/plugins/{plugin_id}` before uploading, and members stay on it while the new version is scanned. The cost is that a pin is permanent, and later API uploads are served only when someone chooses them.